### `stoppedByMessage` in `Glob` and `Grep` output (Python Agent SDK)

`stoppedByMessage` is an optional bool that appears in the output of two Python Agent SDK search tools: `Glob`, which matches files against a glob pattern, and `Grep`, which searches with a regular expression. It is True when a message sent to Claude stopped the search. The key requires Claude Code v2.1.354 or later.

```python
# Excerpt of both the Glob output and the Grep output
{
    "stoppedByMessage": bool | None,
}
```